The iteration loop of Anthropic's StockPilot workshop has four steps. A participant edits `agents/starter/agent.py`, updates the agent config on Claude Managed Agents (about 15 seconds), runs a subset of the evals, and reads the new session in the Console.

```bash
uv run deploy starter
uv run evals --agent starter --task <subset>
```

The eval command should be run before editing, for a baseline, and again afterward to see what flipped. For the slow tasks F1 and R9, `evals/baseline_starter.json` already holds baseline numbers, so running them can be skipped.